**Worked example: reading budget signals from a multiagent Managed Agents session**

A team runs a Claude Managed Agents session in which a coordinator delegates research to two subagents. The session has a session budget, a cap at which it pauses. The team's endpoint subscribes to thread and session webhooks. Delivery order is not guaranteed, so the events below are grouped by meaning.

**Threads open.** Three `session.thread_created` webhooks arrive although there are two subagents. The third is explained by the session's advisor, since consulting it fires the same type as opening a subagent thread.

**The cap is hit.** `session.budget_reached` arrives, telling the team that the session reached its budget and paused. For this budget value it will not fire a second time. A `session.thread_idled` webhook also arrives for a subagent. That type concerns child threads alone and can mean either a wait for input or a pause at the cap.

**The session-level view.** The whole session has paused, so `session.status_idled` fires too. To confirm the reason, the handler lists the session's events and inspects the newest `session.status_idle` entry, because neither the thin payload nor the session object contains `stop_reason`. It reads `budget_reached`. Had the other subagent been waiting on a tool ask at that moment, the ask would have taken precedence over the cap at the session level.

**Resuming.** Sending `user.message` now would return a 400. The team changes the budget, one of the two actions that resume the session, the other being removal. The move back to `running` produces `session.status_run_started`.